On the Claude Code analytics dashboard, work done in GitHub Enterprise Server repositories still appears in the usage metrics. One kind of measurement is missing for those repositories, because it depends on code being hosted on github.com. That unsupported feature is contribution metrics, an exception within the GitHub Enterprise Server support that Team and Enterprise plans have.